Whether `low` effort is safe for a workload depends on the model, as Anthropic's internal defect-search benchmark showed for models working without subagents. For Claude Opus 5.5, mean F1 sank to 0.489 at `low` from 0.850 at `high`. Another model barely moved, scoring 0.829, 0.839, and 0.847 at `low`, `medium`, and `high` for $527, $603, and $716 USD per run; that was Claude Fable 5.1. Its successor gave up 4.3 points at `low` relative to `high` in exchange for a 37% saving, in pre-release runs of Claude Fable 5.2.